**Claude Desktop on 3P is showing me a code and pointing me to microsoft.com/devicelogin. Is that normal? And does IT need to enable something?**

That is the device-code flow for the Foundry provider, and it is expected. It runs when the managed-configuration key `inferenceFoundryAuthFlow` is set to `device-code`, which is also the default for that key. Claude Desktop displays a code, and you enter it at microsoft.com/devicelogin to complete the Entra ID sign-in. Your IT team has one prerequisite for this flow: the Entra ID app registration that Claude Desktop uses must have **Allow public client flows** enabled. If the sign-in doesn't go through, ask them to check that setting on the registration.